**Q: If I have a valid token and know someone else's session ID, the Kubernetes gateway in the Agent SDK hosting cookbook will let me post to it, won't it?**

It will refuse. In the Kubernetes tier of the Claude Agent SDK hosting cookbook (anthropics/claude-cookbooks), the gateway records in Redis which tenant created a session and checks that record on every later request. Suppose the demo tenant `alice` creates a session. The same call made with the token of the other demo tenant, `bob`, returns:

```
403 {"detail":"session belongs to another tenant"}
```

A request that carries no token at all gets `401` instead.